**`system.message` appends; it doesn't rewrite**

The `system.message` event gives an existing Claude Managed Agents session (beta) additional guidance at the system level. It works by appending, and only on models that support it. What it leaves alone is the agent's configured `system` field, which holds one value from the moment the session is created until the session ends. A different `system` value has to be chosen through an agent configuration override at session creation.